# Lookup Table: 0.x Spellings and Their Replacements in `anthropic` Python SDK 1.x

Use this table when a type checker such as `pyright` or `mypy` flags a line after installing version 1.x of the `anthropic` Python SDK. Every row is a breaking change.

| Written for 0.x | Required on 1.x |
|---|---|
| `BetaBase64PDFBlockParam` | `BetaRequestDocumentBlockParam` |
| `Transport`, `AsyncTransport`, `ProxiesTypes` | the corresponding names from `httpx2`, the SDK's HTTP package |
| `READ_MAX_BYTES` | `DEFAULT_MAX_FILE_BYTES` |
| `parse(stream=)` | `messages.stream()` |
| `compaction_control` | server-side compaction |
| `body=bytes` | `content=` |
| `output_format={...}` with a raw dict | `output_config={"format": ...}` |
| `.text` on a raw response | `.text()` |
| `.content` on a raw response | `.read()` |

Four points do not fit in a cell.

**The output format row has an exception.** It applies to raw dicts wherever they occur, helper methods included. A helper that receives a model class, as in `output_format=Model`, is already correct and is left as it is. A blind search-and-replace on `output_format` would damage those calls.

**Async raw responses need `await`.** For results of `.with_raw_response` on the async client, `parse()`, `json()`, `text()` and `read()` must each be awaited, so an async `.content` turns into `await raw.read()` when `raw` holds the response.

**Annotations change too.** Type hints that name `LegacyAPIResponse` have to be replaced.

**Runtime type checks need a second look.** An `isinstance` test against `Stream` must be retargeted during the upgrade.

Once the edits are in, `python -m compileall -q <scope>` should pass, and rerunning the type checker catches nearly every call site that was missed.